**Q: I've run acquisition diligence for years, and we're about to get a data room with hundreds of agreements. What does Claude offer for that kind of work?**

The Corporate Legal plugin for Claude is the one aimed at it. Anthropic describes the plugin as "M&A diligence at scale" and names five tasks. Corporate Legal extracts issues from a data room, builds disclosure schedules, drafts board consents, tracks the closing checklist, and runs tabular review across hundreds of agreements. Mergers and acquisitions are only part of its scope. The plugin's setup is modular, covering four areas: deals, board work, public company governance, and entity compliance.